**Logging `input_transformations` from every response**

`input_transformations`, logged on each Claude API response, exposes thinking blocks that failed the prefix check (content before them changed) and reached the model without an error. That can happen on Claude Fable 5.1, Claude Opus 5.5, Claude Sonnet 5.5, and Claude Haiku 5.5. Send the beta header and leave `prefix_mismatch_behavior` unset. The header adds the array and doesn't alter what the model receives. In Python:

```python
import anthropic

client = anthropic.Anthropic()

def send(messages):
    response = client.beta.messages.create(
        model="claude-haiku-5-5",
        max_tokens=16000,
        thinking={"type": "adaptive"},
        messages=messages,
        betas=["thinking-binding-controls-2026-08-01"],
    )
    print(response.input_transformations)
    return response
```